# Worked example: what Claude reads from each browser member

Consider a custom driver for the beta browser toolset in Anthropic's Python or TypeScript SDK, serving an agent on `claude-opus-5-6`. A driver is the class that operates the browser, and its members are the operations Claude can call. The steps below suppose a series of calls and trace how each return value becomes a tool result.

1. **`navigate`.** The member hands back a `BetaBrowserNavigateResult`. The SDK renders it in the form `Navigated to {url} — {title} (HTTP {status})`.
2. **`screenshot`.** The return type is `BetaScreenshotResult`, delivered as a single image block. `zoom` uses the same type and also yields one image block.
3. **`get_page_text`.** This member returns a string, and Claude reads that string. Five other members behave the same way: `read_page`, `find`, `read_console`, `read_network` and `javascript_exec`. When the string is empty, Claude sees `(empty)`.
4. **`left_click`.** An action member returns either nothing or one line of text. Claude gets a brief confirmation such as `Clicked.`, and a returned line follows in a separate text block.
5. **`new_tab`.** The driver returns a tab entry, as it also does for `switch_tab`. `list_tabs` returns a list of entries, and `close_tab` returns nothing. For all four, the only thing Claude reads is the `browser_state` block.

That block is assembled from the driver's state report, which lists the open tabs and what has changed. It ends every successful result above, so the click in step 4 produces a confirmation, the optional line and then the block. Had any step failed, its error result would have come without a `browser_state` block.